A developer connected Claude to her project's issue tracker through an MCP (Model Context Protocol) integration and asked for a summary of open bugs. Claude pulled many records through tool calls and wrote a short overview. She wants to show the overview to a contributor and wonders whether the full pile of retrieved records would come along.

It would not. When a Claude chat that uses MCP integrations is shared, the raw data retrieved from MCP tool calls stays hidden in the shared snapshot and remains private. Viewers see the conversation and the final chat output, so any bug details that Claude wrote into its overview are visible. She shares by clicking "Share" in the upper right corner and again in the pop-out. Users on Team and Enterprise plans can't share publicly.